Teams deciding how to implement AI agents can draw on real-world use cases from across industries, a treatment of architectural patterns with their trade-offs, and decision frameworks, all collected by Anthropic in one guide. Its coverage runs from single-agent systems for focused tasks to multi-agent architectures for challenges that are complex and span multiple domains. The guide is titled "Building effective AI agents."